Guidance on filter types, on signal-based sorting, on the distinctions between object types and on list-building strategies is kept in a separate file from the main instructions of the Common Room plugin's prospect skill. That skill builds account and contact lists using Common Room's Prospector. Under "Reference Files", it points to the document covering those four subjects by its path, `references/prospect-guide.md`.